The beta helper `mcpResourceToFile()` in the Anthropic TypeScript SDK accepts a Model Context Protocol (MCP) resource of any MIME type and turns it into a value for the `file` parameter of `anthropic.files.upload()`. Its sibling `mcpResourceToContent()` is stricter and throws `UnsupportedMCPValueError` for a MIME type that the Claude API doesn't support. Below, `mcpClient` is a connected MCP client and `anthropic` is the SDK client.

```typescript
import { mcpResourceToFile } from "@anthropic-ai/sdk/helpers/beta/mcp";

const fileResource = await mcpClient.readResource({ uri: "file:///path/to/data.json" });
await anthropic.files.upload({ file: mcpResourceToFile(fileResource) });
```